**Forcing JSON and category labels on Claude Haiku 5.5**

*For years my trick has been ending `messages` with an assistant turn containing `{` so the model emits JSON. My ticket classifier does something similar. Does that carry over?*

No. A final assistant turn for the model to continue is called a prefill. Claude Haiku 4.5 accepts one when thinking is off, but Claude Haiku 5.5 answers it with a 400 error, and disabling thinking doesn't change that. Make the last entry in `messages` a user turn, then enforce the format another way. For the JSON case, use structured outputs. For the classifier, you can also use a tool with an enum field that lists your allowed categories.